**Q: A teammate just messaged me "Zoom Meeting SDK isn't working." What do I ask before I start guessing?**

The forum-questions reference in the Zoom plugin (part of Anthropic's knowledge-work-plugins repository) puts five routing questions first:

1. Which platform is it: Web, Android/iOS, Windows/macOS, or Linux headless?
2. On the web, is the integration Client View (CDN plus `ZoomMtg`) or Component View (npm plus `ZoomMtgEmbedded`)?
3. Is the user joining as a participant or starting the meeting as host?
4. Which auth inputs does the teammate have?
5. What is the exact error, meaning the full code or message, and which SDK version produced it?

The reference labels these "Fast Routing Questions (Ask First)", so they come before any troubleshooting.